# Timeline: One Zoom Meeting as an Integrated App Sees It

This sequence traces the flow in "Meeting Details with Event Subscription", a guide from the partner-built Zoom plugin in the anthropics/knowledge-work-plugins GitHub repository. The flow has a one-time setup phase and a runtime phase, and it relies on webhooks, the notifications Zoom sends to an app's endpoint when an event occurs.

**Once, during setup.** The developer configures event subscriptions for four events: `meeting.started`, `meeting.ended`, `meeting.participant_joined` and `meeting.participant_left`.

**At the start of runtime.** The app calls `GET /meetings/{meetingId}` on the Zoom REST API and stores meeting info, including the topic, host, settings and `join_url`. The guide's sample function for this call, `getMeetingDetails(meetingId, accessToken)`, hands back a wider set of fields. Identity and description come from `id`, `uuid`, `topic`, `type` and `status`. Scheduling comes from `start_time`, `duration` and `timezone`. The host is described by `host_id` and `host_email`, and the remaining fields are `join_url`, `password` and `settings`.

**When the meeting begins.** A `meeting.started` webhook arrives, and the app updates the meeting's status and notifies users.

**As people arrive.** Each `meeting.participant_joined` event is used to track attendance.

**As people go.** On `meeting.participant_left`, the app logs the departure time.

**When the meeting closes.** The `meeting.ended` event tells the app to finalize its records and trigger post-processing.